Connecting a bucket is only part of the job for the developer of a comic-book store's recommendation bot. He also has to open the Claude Console from AWS, work with workspaces and register an encryption key, and his custom IAM policy mentions none of that.

On Claude Platform on AWS, the first two parts of Enterprise Frontier Safeguards (EFS, in beta) setup are adding cloud resources and turning on EFS for a workspace. Those parts also need these eight IAM actions:

- Console: `AssumeConsole`
- Workspaces: `CreateWorkspace`, `ListWorkspaces`, `GetWorkspace`, `UpdateWorkspace`
- Keys: `RegisterKey`, `ListKeys`, `GetKey`

They are listed on the "IAM actions for Claude Platform on AWS" page. They come on top of the `aws-external-anthropic` storage and account actions and two AWS STS actions, `sts:GetWebIdentityToken` and `sts:TagGetWebIdentityToken`. Attaching a key requires the KMS permissions for that key as well.